At the end of the quarter, a research institute's IT admin, Kenji, is asked how much Claude usage went to one grant. The institute is on Claude Enterprise, and its researchers have been labeling their work with the grant's cost code. Kenji needs to know where those costs show up.

He should open the Spend by tag page. That is where Claude Enterprise admins find the spend for tagged work, shown by tag. Under the beta of tags on chats and sessions, which Anthropic announced on December 11, 2026 for eligible Claude Enterprise organizations, a tag can be placed on a chat, a Claude Code session, or a Cowork task. If the researchers used a code such as CC-1042, Kenji can see the spend for that work under that tag.